Sunday is quiet for a payroll-FAQ drafting tool, so an empty backlog tells its developer nothing about whether the machines will be ready on Monday. He wants a page when nobody is listening for jobs. The tool runs on Claude Managed Agents (beta) with self-hosted workers, and the queue stats include a liveness field: `workers_polling`, the number of workers that polled within the last 30 seconds.

```python
import os

import anthropic

client = anthropic.Anthropic()

stats = client.beta.environments.work.stats(os.environ["ANTHROPIC_ENVIRONMENT_ID"])
if stats.workers_polling == 0:
    print("no worker has polled in the last 30 seconds")
```

This Python check is useful with an empty queue because it counts polling workers, whereas `depth` counts waiting items. Java and PHP name the field `workersPolling`, and C# and Go name it `WorkersPolling`. He runs the check from monitoring tooling off the worker host, with the organization API key.